Gainsight (Staircase AI) is a plugin listed in the Claude marketplace on claude.com. Its tagline reads "Power AI Workflows with Customer Context." The plugin brings live customer intelligence from Staircase AI, a Gainsight product, into Claude, so the customer information that Claude works with comes from that Gainsight system. The marketplace page for the plugin carries an "Add to Claude" link.